# Code review: a bash script that provisions an MCP tunnel

The script under review calls Create Tunnel in the Claude API's Tunnels API, a research preview for MCP (Model Context Protocol) tunnels that may change without a deprecation period.

```bash
for attempt in 1 2 3; do
  curl https://api.anthropic.com/v1/tunnels \
      -H 'Content-Type: application/json' \
      -H 'anthropic-version: 2026-10-21' \
      -H 'anthropic-beta: mcp-tunnels-2026-06-22' \
      -H "Authorization: Bearer $ANTHROPIC_API_KEY" \
      -d '{"display_name": ""}'
done
```

**Blocking: the loop.** `POST /v1/tunnels` is not idempotent. Each successful call provisions another tunnel and allocates a fresh hostname for it, so three valid requests leave three tunnels behind. Remove the loop.

**Blocking: the empty name.** `display_name`, the only body parameter, must be 1 to 255 characters long when it is a string. It is optional, so either omit it, send null, or supply a real label.

**Suggested: keep the response.** The script never stores the result. A successful call returns status 200 with the tunnel object, whose `id` is the unique identifier and starts with `tnl_`. Track the tunnel by that `id` and not by its label, because the returned `display_name` is null whenever the name is unset or withheld.

**Approved: the headers.** The required `anthropic-beta` value is present.

Revised version:

```bash
curl https://api.anthropic.com/v1/tunnels \
    -H 'Content-Type: application/json' \
    -H 'anthropic-version: 2026-10-21' \
    -H 'anthropic-beta: mcp-tunnels-2026-06-22' \
    -H "Authorization: Bearer $ANTHROPIC_API_KEY" \
    -d '{"display_name": "Internal MCP servers"}' > tunnel.json
```